An infrastructure lead at a game studio has a rack of build machines set aside and wants a constant amount of capacity for her team's coding-agent work. She would like to pick a number, keep it running and let the work spread across it.

Claude Code self-hosted environments support that arrangement. These environments run Claude Code sessions on an organization's own infrastructure using runners, long-lived processes that pick up sessions and start a Claude Code process for each one. Runners come in two modes, fixed and on-demand. In fixed mode, the organization keeps a set number of runners running, and sessions are distributed across them. That matches her plan: she chooses how many runners stay up, and incoming sessions are shared among them. On-demand mode, the alternative, starts and stops runners as demand changes.